Each equipment lease in a farm-machinery rental app fits comfortably in one request to Claude Opus 5.6 through the Claude API. Still, reviewers now and then spot a detail from deep in a lease that the single summary skipped. The developer assumed that splitting documents up was only for oversized files.

Meta-summarization means summarizing a document chunk by chunk and then combining the chunk summaries into one final summary. When the entire document fits within Claude's context window, the technique isn't strictly necessary. It becomes essential in two cases: documents that exceed the context window, and summarizing multiple related documents together.

It can be worth trying here anyway, because meta-summarization often captures additional important details in the final summary that a single-summary approach missed. The developer can run both approaches on the same leases and compare the results.